**Q: I run operations at a small charity and we're already on a Claude Team plan. I assume I have to buy the new nonprofit plugin and install it myself?**

You don't. Nonprofits on Claude Team and Enterprise plans get the Claude for Nonprofits plugin installed automatically, and Anthropic charges nothing extra for it. The first step Anthropic recommends is asking Claude to map where your organization keeps its information. That order matters because the plugin's other skills build on the map once it exists. If you want to watch the skills in action, Anthropic points users to Claude Academy.